Defining the problem took a lot longer than building the tool, even for a team that already understood the problem well. A majority of the team's time went to problem definition, while developing the dashboard with Claude was the easiest step. Kristy Crabtree reported this split when Anthropic asked what she would tell organizations starting with AI. She was drawing on the health-data dashboard pilot that the International Rescue Committee (IRC), where she is Global Lead of Technology for Programs, carried out in Burkina Faso.